Missing skills, or a missing Add option, can stop an individual Claude.ai user from uploading the Clinical Trial Protocol Draft Generation skill's ZIP file, `clinical-trial-protocol-skill`. People on a Team or Enterprise plan take this problem to their team admin. Other individual users open Settings, run a search, and confirm that one setting is turned on; the term to search for is "Code execution".